The `anthropic_organization_users` data source in the public beta Anthropic Terraform provider takes three arguments, and none of them is required. `email` is a String that filters by user email. `max_items` is a Number, and `roles` is a List of String. A block may set any of the three or leave them all out.

```hcl
data "anthropic_organization_users" "filtered" {
  email     = "person@example.com"
  max_items = 10
  roles     = ["user"]
}
```